Some network policies block loopback redirects to `127.0.0.1` or `localhost`, and some Entra Conditional Access policies block the device-code authentication flow. Claude Desktop on 3P offers a Microsoft Entra sign-in on Windows and macOS that needs no loopback redirect on the device and that a device-code block doesn't touch. This is sign-in through the OS identity broker, where the operating system shows its own account picker and issues the token through its broker.